A fleet-maintenance company is moving its repair-manual assistant from Claude Models on Google Cloud (Anthropic managed) to Claude Models on Google Cloud (Google managed). Its hand-written retry resends refused questions to a second model with a token that keeps the cached manuals cheap, and every request sends `server-side-fallback-2026-06-01`. The migration checklist says "same cloud, no header changes."

That line is wrong for fallback credit, the Messages API beta behind the token. The Anthropic managed offering accepts any of four beta headers: `fallback-credit-2026-07-01`, `fallback-credit-2026-06-01`, `server-side-fallback-2026-07-01` or `server-side-fallback-2026-06-01`. The Google managed offering has only two options, `fallback-credit-2026-07-01` or `fallback-credit-2026-06-01`. Switching to `fallback-credit-2026-07-01` on the first request and the retry suits both offerings, so the change can ship ahead of the move. On the Google managed side, the `fallback_credit_token` is bound to the caller identity, because there are no workspaces.